**Decision guide: which RBAC Roles endpoint to call in the Claude API**

The Claude API's beta organization endpoints include three for RBAC Roles (RBAC being role-based access control). Choosing among them depends on whether a role ID is already known and on whether the question is about the role or about its permissions.

**The question is which roles the organization has.** Call List RBAC Roles. Its path, `GET /v1/organizations/rbac_roles`, carries no role ID, and the endpoint lists the RBAC Roles in the organization.

**The question is about one particular role, and its ID is known.** Get RBAC Role is the fit. Put the ID in place of the placeholder in `GET /v1/organizations/rbac_roles/{rbac_role_id}` to retrieve that RBAC Role.

**The question is what a given role allows.** List RBAC Role Permissions handles this case. It takes the same `{rbac_role_id}` placeholder, followed by one more segment: `GET /v1/organizations/rbac_roles/{rbac_role_id}/permissions`. The endpoint lists the permissions the RBAC Role grants.

| Question | Endpoint | Role ID in the path |
|---|---|---|
| Which roles exist in the organization? | List RBAC Roles | No |
| What is this role? | Get RBAC Role | Yes |
| What does this role grant? | List RBAC Role Permissions | Yes |

Two of the three endpoints therefore need a role ID, and only List RBAC Roles can be called without one. Get RBAC Role and List RBAC Role Permissions differ in their paths solely by the trailing `/permissions`.